**My Claude API call to get a skill version returned a 400. I went hunting through the response headers for something like `organization_on_hold` and found nothing. Where is that code?**

Look in the response body. For the Get Skill Version endpoint, `GET /v1/skills/{skill_id}/versions/{version}`, the specific code is the value of `error.details.error_code`. Start at the `error` object, open `details`, and read `error_code`. Two values are specific to this endpoint's error list, `organization_on_hold` and `claude_code_key_creator_not_member`, and since each uses HTTP status 400, that field is how you tell them apart. The endpoint can also return the general HTTP errors that any method can return, so handle those as well.